# Timeline: the opening stages of one proof in the math-olympiad skill

The math-olympiad skill, part of Anthropic's anthropics/claude-plugins-official repository, takes an olympiad proof through a fixed sequence.

**Before any solving (step 1).** Claude lists 2-3 readings of the problem statement and asks whether each is trivial. Where one reading is easy and another hard, the hard one is treated as almost certainly intended. Claude then states which interpretation it is solving and why. The skill cites the Aletheia case study, in which 50 of 63 "technically correct" solutions addressed the wrong interpretation, and notes that olympiad problems often contain a trap easy reading.

**Candidate generation (step 2).** Between 8 and 12 attempt agents start in parallel. Each solves, self-improves, self-verifies and corrects, then repeats. The skill calls this the Yang-Huang structure and says it achieves 85.7% on IMO, adding that one-shot solving isn't enough.

**Stopping.** An agent finishes when self-verification passes clean twice, when 5 rounds are done, or when its approach is fundamentally wrong. A failure or timeout earns one retry.

**Reporting.** Only the final state comes back, without intermediate rounds:

```
**Verdict**: complete solution | partial result | no progress
**Rounds**: [how many verify→correct cycles]
**Method**: [key idea, one paragraph]
**Detailed Solution**: [full step-by-step, every step justified]
**Answer**: [if applicable]
**Self-verification notes**: [what you caught and fixed; remaining concerns]
```

The solver prompt has already told the agent that "A correct answer from flawed reasoning is a failure" and that it must never hide gaps.

**Hand-off to the verifier.** The solver's thinking is removed first, because the skill holds that seeing the reasoning biases a verifier toward agreement. A verifier in a fresh context gets the cleaned proof only.